**"Only Slack workspace admins (or Enterprise Grid org admins) can link this workspace to a Claude organization"**

This Claude Tag reply to `@Claude connect` means Slack reports that the sender does not hold the workspace admin role, so no pairing code was issued. Being a Claude Owner does not satisfy the check, because the Slack-side role is what counts. A Slack workspace admin needs to run `@Claude connect` instead; on Enterprise Grid, a Grid organization admin also works. Their reply should contain a pairing code.